**How a document becomes context for Claude**

Turning a document into context for one question starts with breaking the text into chunks. Each chunk is converted into an embedding, a list of numbers, and those lists go into a vector database. When a query arrives, it passes through the same embedding model, and the database looks for the closest stored embedding. A final prompt then presents the question and the best-matching chunk to Claude. These six steps together form the complete retrieval-augmented generation (RAG) pipeline described in the Claude Academy course on Claude with Google Cloud's Vertex AI.